Grace's provisioning script at a publishing house timed out while creating a set of access grants for Claude in Slack. It retried automatically, and now two entries carry the same name.

The script had called Create Bundle in the Claude Tag beta API, where a Bundle can hold Plugins, repositories, credentials and domains. Two Bundles can have the same `display_name`, so sending the request again creates a second Bundle.

After a timeout or a 5xx error, the caller should wait briefly, then list the Bundles before sending the request again. Grace changes her retry logic to make these calls in order:

```
GET /v1/organizations/claude_tag/bundles
POST /v1/organizations/claude_tag/bundles
```

The list comes newest first by `created_at`. The script sends the second call only if the Bundle is missing from it.